Order matters when a platform readies a project to call Claude Models on Google Cloud (Google managed). Enabling `aiplatform.googleapis.com` and the needed Model Garden models comes only after the Anthropic account team confirms that Google enrolled the project, and a 15-minute wait follows before any request. That enrollment is requested through the account team after the project is switched on in the Verification Portal (Programs > Enterprise Frontier Safeguards > Google Cloud projects). An unlisted project is a matter for the account team. Together these steps enroll the project in Enterprise Frontier Safeguards (EFS, beta).